The full and lite forms of `report.html` expose different evidence from an eval hill-climb on a Claude-powered app: the full viewer offers transcripts, while the lite version offers trace files. Either form is where per-case detail lives after the loop of running the eval, changing the code and rerunning has ended. The short text report that accompanies it, in a PR description or a markdown file, refers readers to `report.html` for that material and does not repeat it inline.